`mcp_server_name` is the field of an `mcp_toolset` entry that says which declared MCP server the toolset refers to. In Claude Managed Agents (beta, `anthropic-beta: managed-agents-2026-04-01`), its value repeats the `name` of an entry in `mcp_servers`. Both entries go in the same `POST https://api.anthropic.com/v1/agents` body, one in `mcp_servers` and the other in `tools`:

```json
{
  "name": "MCP Agent",
  "model": "claude-opus-5-6",
  "mcp_servers": [
    { "type": "url", "name": "my-tools", "url": "https://my-mcp-server.example.com/sse" }
  ],
  "tools": [
    { "type": "mcp_toolset", "mcp_server_name": "my-tools" }
  ]
}
```

Here the shared string is `my-tools`.